A timeout after 30 seconds, 90 seconds, 2 minutes or 5 minutes matches one of the wait limits in Claude for M365. The shortest, 30 seconds, applies to Word text edits. Steps in which Claude runs code are allowed 90 seconds. For the remaining steps, writing cells among them, the limit depends on the platform: 2 minutes in Office on the web, 5 minutes in desktop Office. Heavy work can exceed any of these.